Overnight, a car marketplace has one agent check thousands of dealer listings by writing a script that starts many helper agents and merges what they find. The team runs self-hosted Claude Managed Agents on Kubernetes, and its processor allocation is still a guess made during the prototype.

That fan-out is a dynamic workflow, a beta feature whose script the server runs in the background as a workflow run. With `scheduler.max_concurrent_turns` at its default, one server runs up to 128 workflow agents at once. If runs often approach 128, as the nightly listing check does, the recommended CPU is 4 vCPUs for each server.

To apply it on Kubernetes, set `requests.cpu` under `server.resources` in the server values file. The memory recommendation for the same load is 8 GiB, plus 1 GiB with the Files API, set through `limits.memory`. A Docker Compose deployment sizes the host instead.